**Vehicle-routing optimization through the cuOpt Python API**

Vehicle-routing optimization, covering the problem types abbreviated VRP, TSP and PDP, is available as agent skills that work through the cuOpt Python API. According to NVIDIA's Claude marketplace entry, its skills for accelerated-computing workflows are "starting with cuOpt vehicle-routing optimization (VRP, TSP, PDP) via the cuOpt Python API." The plugin that carries these routing skills is NVIDIA Skills.